**Q: I'm a keyboard person and hate clicking through menus. When the Claude Code VS Code extension misbehaves, can I just type something to report it, ideally with my description in the same line?**

Yes. Type `/bug` or `/feedback` in the prompt box, and either command opens the problem report. Text that you add with the command is optional and prefills the report:

```text
/bug The prompt box stopped responding after I reloaded the window
```

Both commands are the typed alternative to clicking `/` and choosing **Report a problem**, and they need Claude Code v2.1.229 or later. If feedback has been turned off, for example by your organization's policy, `/bug` and `/feedback` show a notice saying so and the report doesn't open.